**Troubleshooting a Claude Managed Agents launch: questions and answers**

These answers follow cma-api.md, the API reference inside the launch-your-agent skill (GitHub repository anthropics/launch-your-agent).

**"I can't see it in the Console."** Check the workspace. An API key belongs to one workspace, every object made with the key lands there, and the Console shows only the workspace selected at the moment.

**Why does jq choke on a session response?** The payload embeds the agent's `system` prompt, complete with literal newlines and control characters that jq will not accept. Use Python with `json.JSONDecoder(strict=False).decode(...)`. Adding `-o /tmp/resp.json -w '%{http_code}\n'` to curl makes errors easier to read.

**Why did an agent update return 409?** The `version` sent did not match the current one. That field is an optional concurrency guard, and omitting it gives last-write-wins.

**Why did entries vanish after an update?** Each update makes a new version in which arrays are replaced whole. Omitted fields are preserved.

**Why does a call fail on a field name?** The live docs win over cma-api.md: check, adapt, retry once. The file reflects platform.claude.com/docs/en/managed-agents/* as read on 2026-06-14, with a refresh on 2026-09-21 whose added shapes had not yet been run.

**Why was `> .env` blocked?** That shell redirect is typically permission-blocked. When `ANTHROPIC_API_KEY` is not already in the shell (where it would be copied into `.env` unprinted), Claude creates `./my-agent/.env` with the Write tool, applies `chmod 600`, adds it to `.gitignore`, and asks the founder to paste the key via the absolute path.

**What if the key ended up in the chat or an exported transcript?** That breaks the skill's only hard rule on keys, and the founder is told to rotate it.